To show managed-agent sessions running on hardware a developer controls, the anthropics/claude-quickstarts repository includes a Docker demo whose agent is described as "A general assistant whose tools run in a Docker container you host". That assistant uses the model `claude-opus-5-5`, set by this line:

```yaml
model: claude-opus-5-5
```

The agent is called "Self-hosted sandbox demo". Within the demo's directory, `managed-agents/self-hosted-sandboxes/docker`, the file that defines it is `agents/sandbox-demo.md`.